**Q: Cache hit on Claude Mythos 5: price? And can I reuse the ratio for other models?**

A prompt cache read on Claude Mythos 5 is $1 per million tokens, one tenth of its $10 base input price. Don't copy that ratio across the lineup, because the percentage is set per model:

- **2.5% of base input:** Claude Mythos 5.1, Claude Mythos 5.2, Claude Fable 5.1 and Claude Fable 5.2
- **5% of base input:** Claude Opus 5.5, Claude Opus 5.6, Claude Sonnet 5.5 and Claude Sonnet 5.6
- **10% of base input:** Claude Mythos 5

For example, Claude Fable 5.2 has an $8 base input price, so 2.5% works out to $0.20 per million tokens read, a fifth of what Claude Mythos 5 charges.